**Troubleshooting: the Anthropic SDK is not using Workload Identity Federation**

*Symptom.* You configured Workload Identity Federation (WIF), which swaps an identity provider's JWT for a short-lived Anthropic token, yet the SDK authenticates with another credential or reports an error about a profile.

*Background.* The SDK checks credential sources in a fixed sequence and stops at the first one that yields a credential:

1. A constructor argument: an API key, access token or credentials.
2. `ANTHROPIC_API_KEY` or `ANTHROPIC_AUTH_TOKEN`.
3. `ANTHROPIC_PROFILE`.
4. The federation environment variables.
5. The active profile named in `<config_dir>/active_config`, or else a profile called `default`.

*Check the code.* A credential passed to the client constructor beats everything in the environment.

*Check for leftover keys.* After a migration from API keys, a remaining `ANTHROPIC_API_KEY` or `ANTHROPIC_AUTH_TOKEN` displaces federation altogether. Blanking the variable is unreliable, because an empty value can still occupy its slot. Remove it with `unset`.

*Check `ANTHROPIC_PROFILE`.* A profile is a named configuration file. A value such as `staging-profile` makes the SDK load `<config_dir>/configs/staging-profile.json` ahead of your federation variables. When that profile does not exist, the SDK raises an error and does not continue to step 4.

*Check that the variable set is complete.* Step 4 activates only with `ANTHROPIC_FEDERATION_RULE_ID`, `ANTHROPIC_ORGANIZATION_ID` and either `ANTHROPIC_IDENTITY_TOKEN_FILE` or `ANTHROPIC_IDENTITY_TOKEN`. The organization UUID appears on the Claude Console's Organization settings page. A missing `ANTHROPIC_WORKSPACE_ID` does not block activation.